Some strings in Go code for Claude Managed Agents are wrapped in `anthropic.String`, such as an agent's `System` prompt, but the text of a user message is not one of them. It is assigned directly to `Text` on `anthropic.BetaManagedAgentsTextBlockParam`. The ampersands appear one level up, because the Anthropic Go SDK's event unions (beta namespace) expect a pointer for the selected variant. Those pointer-taking fields are `OfText` for the text block and `OfUserMessage` for the enclosing message.

```go
Events: []anthropic.BetaManagedAgentsEventParamsUnion{{
    OfUserMessage: &anthropic.BetaManagedAgentsUserMessageEventParams{
        Content: []anthropic.BetaManagedAgentsUserMessageEventParamsContentUnion{{
            OfText: &anthropic.BetaManagedAgentsTextBlockParam{Text: "Review the auth module"},
        }},
    },
}},
```